Signed HTTP calls written by hand are what a developer expects to need for his Go ticket-triage worker at a concert venue, since the venue reaches Claude through AWS. The Anthropic Go SDK already supports Amazon Bedrock, so he can install that support for the `bedrock-runtime` endpoint instead:

```bash
go get github.com/anthropics/anthropic-sdk-go/bedrock
```

He also wants the worker to print the available models when it starts. The example for listing available models depends on AWS's Bedrock client, which is a second install:

```bash
go get github.com/aws/aws-sdk-go-v2/service/bedrock
```

If the worker calls a Claude model numbered 4.6 or lower, he pins the SDK version where it is installed. The latest SDK version sends API version `2026-10-21` by default, those models don't support it on Bedrock, and requests that send it can return a 400 error.